**Claude Tag's test-monitoring and triage loops**

Test monitoring and triage are two recurring tasks (loops) that Anthropic's data team runs with Claude Tag in Slack. In test monitoring, Claude provides readouts multiple times a day during a launch or experiment. In one experiment it noticed the settings had changed partway through and helped the team catch and fix the problem early. In triage, Claude tracks the data questions channel and decides for each new question whether to answer directly, start a deeper investigation, or bring in a human. The team described both on August 13, 2026.